Claude Code's auto mode classifier, which judges tool calls in place of routine permission prompts, draws on three sorts of environment entry. What counts as inside your boundary comes from trust slots. What the protective rules handle as high-risk comes from sensitivity slots. The description of your organization, stack, and security posture comes from context slots, which let the classifier interpret the remaining rules for your situation. To see all three kinds printed, run `claude auto-mode defaults`.